**Q: I'm new to embedding Zoom meetings. My understanding is that if the Probe check before a meeting finds any problem at all, I should stop the person from joining. Is that right?**

No, only severe failures block joining. The probe-sdk skill in the partner-built Zoom plugin for Claude, in Anthropic's knowledge-work-plugins repository, covers this in its "Meeting Pre-Join Readiness Gate" scenario. Your app runs Zoom Probe SDK diagnostics before it shows the Meeting SDK join button, and then treats results in two ways. For severe failures, which the skill names as no media permissions or a fatal network score, the app blocks the join. For recoverable failures, it shows the user guidance and a path to retry.